# Design note: settings and tokens are separate in the `ant` CLI

Two files stand behind a signed-in profile in Claude Platform's `ant` CLI. A profile is the named configuration that a sign-in is stored under. Signing in with `ant auth login` writes credentials to `credentials/<profile>.json`, and the first sign-in for a profile also creates `configs/<profile>.json`.

## Editing state directly

The `ant profile` subcommands work on profile state directly. `ant profile list` and `ant profile get` inspect it, and `ant profile set` edits it. Six keys are writable through `ant profile set`:

- `workspace_id`
- `base_url`
- `organization_id`
- `scope`
- `client_id`
- `console_url`

## Why a workspace edit is not enough

A token from an interactive sign-in is scoped to one workspace at most. Writing `workspace_id` records the intended workspace in the profile config, and it does not rebind credentials issued earlier. The config and the token disagree until `ant auth login` runs again under that profile and mints a token for the recorded workspace. Tooling that edits `workspace_id` has to plan for that second sign-in.

## Consequence for automation

The second sign-in is a browser-based OAuth flow against the Claude Console. The `--no-browser` flag supports a remote host by printing the authorize URL, but the returned code still has to be pasted back into the terminal. Interactive sign-in is intended for local development and scripting on your own machine. CI jobs, servers and containers should authenticate the CLI with Workload Identity Federation, which is the non-interactive option for those workloads.